**User profiles for a direct EFS applicant that also serves its own customers**

*One applicant uses Claude through us and also serves it to their own customers. They're applying to Anthropic for Enterprise Frontier Safeguards (EFS) and have no user profile yet. We use Java and the CLI. What do we create?*

For a customer who applies to Anthropic and has no user profile, create one with `access_type` set to `application`. The name is `accessType` in Java and PHP, `AccessType` in C# and Go, and `--access-type` in the CLI. Your applicant falls under an exception on the count, though: a customer who serves Claude to their own customers gets two user profiles instead of one.